**Q: When I retrieve a single key with Anthropic's Admin API, what kind of object comes back, and how would I recognize it?**

The Admin API's Retrieve API Key endpoint (`GET /v1/organizations/api_keys/{api_key_id}`, which needs an Admin API key) returns a `BetaAPIKey` object describing the key you asked for.

In Anthropic's example 200 response, two fields mark what the object is. This excerpt omits the others:

```json
{
  "id": "apikey_01BcDeFgHjKmNpQrStUvWxYz",
  "type": "api_key"
}
```

The top-level `type` is the string `"api_key"`, and the `id` begins with the prefix `apikey_`. `BetaAPIKey` is the name of the return type, while the example JSON labels itself `"api_key"`. The `id` identifies the key and is not its secret, which this endpoint never returns.